**`terminated` is the wrong exit condition for success**

`terminated` means that a Claude Managed Agents session (beta) has ended through an unrecoverable error or through archiving. Finishing a task is neither, so code that blocks until `terminated` appears will not be released by success; a session that completes its work moves to `idle`. Switching the check to `idle` fixes only part of the problem. That status can also appear while a workflow run remains open, so it needs more evidence before the work is declared done.